Business-pulse, a skill in Anthropic's small-business plugin, reads four spending sources when they are connected. Ramp gives the week's company card spend and the account balance, read-only. Gusto gives the next payroll run date and amount. Expensify gives last week's card spend and any expenses missing receipts, also read-only. TikTok Ads gives last week's ad spend, results and cost per result, so that paid spend appears beside the sales it claims to drive.